Different teams in an organization often need different connectors and different levels of access. In Claude, an admin can address this by turning on particular connectors, assigning them to chosen groups or roles, setting the access level, and limiting the permissions Claude may request when members connect, with tighter limits for individual roles. These controls come with Enterprise-managed auth, available on Team and Enterprise plans.